An inventory bot for a bicycle shop needs a stock-lookup tool partway through a chat, and later needs to lose it once the order is closed. The developer wants both changes without touching the request's `tools` array.

On the Claude API, the beta header `inline-tools-2026-09-15` allows a tool to be defined by value, meaning the whole definition travels inside a message. He appends a `role: "system"` message containing a `tool_addition` block, and sets the block's `tool` to a `tool_definition` whose `definition` holds the full `tools` entry: name, description and `input_schema`. The `tool` value looks like this in JSON:

```json
{
  "type": "tool_definition",
  "definition": {
    "name": "check_stock",
    "description": "Look up stock for a part number.",
    "input_schema": {
      "type": "object",
      "properties": {"part_number": {"type": "string"}}
    }
  }
}
```

To withdraw the tool, he appends another `role: "system"` message with a `tool_removal` block, which identifies the tool by reference.